`/Applications` is the system Applications folder on a Mac, and installing Claude Desktop for macOS there sets specific requirements for updates. Users need administrator access. They also need write permissions to three things: `/Applications` itself, `Claude.app`, and all contained files. By contrast, an installation in the user folder `~/Applications` can be updated with no administrator privileges.